A finance student checking a stock write-up for class wants to know which parts a complete report should contain and how the valuation multiple based on expected profits is worked out. The synthesis step of `/research-equity`, a command in the partner-built LSEG Financial Analytics Plugin in Anthropic's financial-services GitHub repository, lists both.

The report presents six parts: a consensus estimates table, a historical financials summary, valuation metrics, price performance, the macro backdrop and an investment thesis summary. Among the valuation metrics is forward P/E, the forward price-to-earnings ratio, calculated this way:

```
forward P/E = price / consensus EPS
```

Consensus EPS is the analysts' earnings-per-share estimate, which the command gathers earlier through `qa_ibes_consensus`. Because the denominator is an estimate rather than reported earnings, the ratio looks forward, and the student can check it by dividing the share price by that estimate.